The "Hard Routing Guardrail" is a read-first rule in the `build-zoom-meeting-sdk-app` skill of the Zoom plugin in anthropics/knowledge-work-plugins. It tells Claude that when a user asks to embed or join meetings inside their app's UI, the request goes to a Meeting SDK implementation. Claude is told not to switch to a REST-only meeting link flow, with one condition: the user explicitly asks for meeting resource management or for browser `join_url` links.